"Open the dashboard, then click the third tab." Support engineer Rahul keeps typing directions like that when he sends teammates a deploy failures page he built with Claude Code, and half of them reply about the wrong tab.

The dashboard is a Claude Code artifact, an interactive page published to claude.ai on Pro, Max, Ultra, Team, and Enterprise plans. When an artifact has several views, such as tabs or sections, each view can be linked directly. Rahul asks Claude for the links:

```text
Give me a link to each tab of the deploy failures dashboard.
```

Every link Claude returns is the artifact's ordinary link followed by an anchor, such as `#overview`. Rahul sends the one that matches the tab he is discussing and drops the written directions.